A contractor, Yusuf, joined a logistics company last week. Claude works on his teammates' GitHub pull requests but not on his, and he suspects that the company hasn't enabled it for him.

PR Steward, a Claude Code feature, can be off for a repository or for an author's GitHub account. As the author, Yusuf can confirm this on his PR Steward settings page at https://claude.ai/settings/claude-code#pr-steward. The page shows a banner when the organization has turned off PR Steward, and it also shows one when the GitHub account that he connected there is excluded.

The fix belongs to an Owner or Claude Ship admin of the Claude organization. Yusuf asks one of them to add the repository if PR Steward is off there, or to change which authors PR Steward works for if his account is the cause.